When a client project ends at a video production agency, a script takes the project's tools away from Claude in the Slack channel. The developer notices that a session already under way still seems to follow the project's instructions.

The script detaches a Claude Tag Bundle, which is a named set of access, including plugins, with optional instructions for Claude. On a detach, Claude Tag does notify running sessions in the affected channel or workspace that their access changed. That notice doesn't guarantee a clean break: a running session might hold on to the Bundle's plugins and its instructions.

A developer using the Claude Tag API (beta, available only to Claude Enterprise organizations) should therefore expect leftovers in sessions that were active at the time of the detach. It is also worth checking for other attachments, since Claude keeps the Bundle's access through any that remain.